**Q: Where exactly does our Anthropic organization ID go on a CMEK key? One coworker says tag, another says label.**

Either could be right, since the spot depends on the key management service (KMS). The organization ID is what ties a customer-managed encryption key (CMEK) to your organization, and it goes in a key policy condition, a label, or a tag. Anthropic's setup page for your KMS shows which.

Two variations matter. On Claude Platform and Claude Enterprise, a key shared between organizations carries each organization's ID. On Claude Platform on AWS, the key policy names your AWS account instead of the organization ID.